**Finding the Wealthbox clients an external change may affect**

When an external change occurs, an advisor faces two questions: who is likely to be affected, and what follow-up should happen? The Wealthbox plugin for Claude, built around advisor workflows for Wealthbox CRM, answers both by reading the change and considering Wealthbox prospects as well as clients. This workflow is the skill called `identify-clients-affected-by-change`.